Splitting Claude Code usage by department or cost center requires tags on the telemetry, such as a department of engineering and a cost center of eng-123. Once set, such tags appear on all metrics and all events, so dashboards in Google Cloud Monitoring, Grafana, Splunk or another monitoring solution can filter and aggregate on them. The tags are supplied through an environment variable named `OTEL_RESOURCE_ATTRIBUTES`:

```
OTEL_RESOURCE_ATTRIBUTES=department=engineering,cost_center=eng-123
```